Diego is a freelance consultant setting up Claude in Office for four clients, each on a different cloud. He wants to know which values to collect from each client before he starts.

A Claude Office add-in manifest, generated with the claude-for-msft-365-install plugin, needs only the keys for the chosen cloud path, not all of them:

- Vertex uses `gcp_project_id`, `gcp_region`, `google_client_id` and `google_client_secret`.
- Bedrock uses `aws_role_arn` and `aws_region`.
- Foundry uses `azure_resource_name` with `azure_api_key`, or runs keyless with `azure_resource_name` plus Entra.
- An LLM gateway uses `gateway_url`, `gateway_token`, `gateway_auth_header` and `gateway_api_format`.

One case combines lists. When a gateway is configured with `gateway_api_format=vertex`, the manifest also needs `gcp_project_id` and `gcp_region`. Diego therefore asks his Bedrock client for two values and his Vertex-format gateway client for six.